**Q: Am I right that customizing the Claude in Office Python bootstrap example means editing the config file and leaving the main app alone?**

Yes. The README for the Python reference server in anthropics/financial-services says everything you need to change lives in `config.py` and that `app.py` should not need edits. In `config.py` you edit `SKILLS` and `MCP_SERVERS`, the catalog you can hand out, and `RULES`, the first-match table that decides who gets what. The README gives one exception. Group membership is read from the Entra ID token's `groups` claim, so if your tenant doesn't emit that claim, you swap the `groups = ...` line in `app.py` for a lookup against your internal directory.